An administrator of a Claude for Enterprise organization with Zero Data Retention (ZDR) will see usage metrics on the analytics dashboard but no contribution metrics. Account emails, usage statistics and similar productivity metadata are still collected for that organization, while prompts and model responses are not stored by the feature. The feature in question is Claude Code Analytics, which ZDR does not cover.